**We put a marker phrase in our system prompt so the hook can spot it. It never shows up. Encoding problem?**

Encoding isn't the cause. The transcript that Inference hooks send to your AI security server never includes system prompts, so the phrase isn't in the request. Tool definitions and Claude's hidden reasoning are excluded as well, and no policy can be written against them.

What the `messages` array of a prompt frame does carry is the conversation up to the current model call: message text, tool calls and their results, text extracted from attachments, and prior turns. Base your allow or deny verdict on that content and on other request fields such as `actor`. Inference hooks are available only to Claude Enterprise organizations.